A front-end designer has two browsers connected to Claude Code through Claude in Chrome, one on her staging site and one for everyday browsing. She needs to be sure that browser actions happen in the staging one.

Claude Code 2.1.154 let Claude in Chrome users pick which connected browser to use, and it offered two routes. The first is the `/chrome` command: she types it and chooses "Select browser…", then picks the browser she wants.

```
/chrome
```

The second route is in-chat. When a browser action runs with multiple browsers connected, she can make the choice in the conversation itself. Either route lets her direct the work to the browser that has staging open.